**Effort on a Claude Managed Agents agent**

In Claude Managed Agents, an agent is a persisted, versioned configuration created through `/v1/agents`. Its required `model` field takes either a bare model ID string or an object. The object form is how the effort level gets set: put the model ID in `id` and the level in `effort`.

```json
{
  "name": "Research agent",
  "model": {"id": "claude-opus-5-6", "effort": "high"}
}
```

Note that `effort` sits inside `model`, next to `id`, while `model` itself is a top-level field of the agent.